When a production Go application handles a request with Claude Managed Agents, the agent should already exist. The per-request work is starting a session with an agent ID that was saved earlier, since an agent persists once it has been made. Agent creation is a setup step. Some teams have to provision agents programmatically, and they can do so in code, still as part of setup. The Anthropic Go SDK call to keep out of request handlers is `client.Beta.Agents.New`.